`ccr_agent_proxy_rule_updated` is recorded in the Activity Feed when a Claude Tag domain entry changes, and it shows the entry's state after the edit. Finding the difference means locating the previous event with the same `rule_id` and setting the two side by side. A new port or a different `action` value turns up this way. An edit to the text of a path pattern or path prefix does not, since rule events never hold that text. The Claude Tag API is a beta, open to Claude Enterprise organizations only.